**`BetaClaudeTagSlackWorkspace` object**

`BetaClaudeTagSlackWorkspace` is the object that represents one Slack workspace set up for Claude Tag in the beta Claude API. List Slack Workspaces (`GET /v1/organizations/claude_tag/slack_workspaces`) returns an array of these objects in `data`. Each has `type: "slack_workspace"` along with `id`, `created_at`, `updated_at`, `settings`, `slack` and `sources`. Beside `data`, the response has a top-level `next_page` field, a string cursor or null.